**Why do twelve engineers show the same limit? Interpreting a Spend Limits API printout**

An admin at a Claude Enterprise organization runs this loop with the Python SDK and sees twelve engineers, all in one group, with an identical amount after the word "of".

```python
client = anthropic.Anthropic()

for effective_limit in client.beta.organization.spend_limits.effective.list(limit=20):
    scope = effective_limit.scope
    if scope.type == "user":
        amount = effective_limit.amount or "unlimited"
        print(f"{scope.user_id}: {effective_limit.period_to_date_spend} of {amount}")
```

Each printed line compares one member's period-to-date spend with their effective monthly limit, meaning the limit that actually applies to them. The `"user"` check guards the read of `scope.user_id`, and `"unlimited"` stands in when a member has no limit.

The printout shows the amount but not its origin. The origin is in the `source` field of each member's row from `GET /v1/organizations/spend_limits/effective`, which names the level the limit resolved from:

- `user`: a per-user override
- `rbac_group`: the member's group
- `seat_tier`: the member's seat tier
- `organization`: the organization-wide default

Suppose all twelve rows say `rbac_group`. It would be a mistake to add up the twelve spend figures and compare the sum with the repeated amount. A group spend limit is a per-member default and not a budget the group shares, so each engineer is measured only on their own spend. The correct comparison is the one already made on each line.

If the admin extends the script to sort members by `source`, it needs a default branch. Scope types in the Spend Limits API are an open set, and code should fall through on an unfamiliar value rather than fail.